Daniel is changing one of the plugins built into Claude Code so that it records an event using a capability a neighbouring plugin provides. He is about to paste the neighbour's type definitions into his own folder.

In the `mods/` folder of anthropics/claude-code, that copy is never made. A mod is a plugin built on a hooks module, and a mod that adds a noun (a member of `$`) keeps its types in one file, the noun contract `types/index.d.ts`. A mod that calls another's noun reads that same file. This works because `mods/tsconfig.json` includes `*/types/**/*.d.ts`, so a call like `$.telemetry.log(…)` in the `diff` mod is typed against the `telemetry` mod's contract as it stands.

If Daniel writes a helper that must name one of those types, he imports it from the providing mod's types folder by path.